A team lead is reviewing several workflows that colleagues wrote, and each one tells Claude which pull request to look at in a different way. He wonders whether there is an agreed layout. The migration guide for Claude Code Action, Anthropic's GitHub action for pull requests and issues, offers one. It says that GitHub context variables can be accessed in the v1.0 `prompt` input, but it recommends the standard `REPO:` and `PR NUMBER:` format for consistency:

```yaml
prompt: |
  REPO: ${{ github.repository }}
  PR NUMBER: ${{ github.event.pull_request.number }}

  Review this PR for security issues
```

The layout is a recommendation, so other uses of context variables remain possible. The guide is firmer on a related point: for PR reviews, always include the repository and PR context in the prompt, so that Claude knows which PR to review.